**Asking PostHog questions in plain English from Claude Code**

An analytics breakdown can be requested as "Query page views by country", and a new test as "Create an experiment to test the new checkout flow". For errors, a user might ask "What are my top errors this week?", while a partial rollout can be phrased "Create a feature flag for 50% of users". All four are prompts that the Claude plugin marketplace listing suggests for the PostHog plugin for Claude Code.